Claude Managed Agents, permission policies included, is a beta product that uses the header `managed-agents-2026-04-01`. The beta is offered on the Claude API, Amazon Bedrock, Claude Platform on AWS, and Claude Models on Google Cloud (Anthropic managed), with some behavior working differently on Amazon Bedrock. It isn't eligible for zero data retention (ZDR), except for self-hosted Managed Agents under Legacy ZDR. Sessions are stateful resources, and their transcripts persist until you delete them.